**Q: Can I make the Go tool runner forget the turn it just received by changing its parameters?**

You can't. The Go SDK's tool runner (beta) appends the assistant message and tool results unconditionally, and modifying `Params` doesn't suppress that step. This sets Go apart from the other SDKs' runners, where modifying state inside the loop can cancel the automatic append.

What parameter edits do in Go is shape the following request. `Params` is a public field, and anything you change on `runner.Params` between calls to `NextMessage(ctx)` applies to the next API request:

```go
// between two NextMessage(ctx) calls
runner.Params.MaxTokens = 2048
```

After this assignment, the next request goes out with an output limit of 2048 tokens, and the previous turn stays in the history.